Researching an account before a call, qualifying an inbound lead, building a prospect list and prospecting in natural language inside Claude are four sales tasks that one marketplace plugin says it suits. The recommendation comes from the plugin's own listing in the Claude marketplace, and the plugin is Lusha, which connects Claude to Lusha's B2B contact and company data.